Report data for Zoom sub accounts spans billing and billing invoices, daily usage, cloud recording usage, telephone activity, operation logs, remote support, sign-in/sign-out activity, upcoming events, active or inactive hosts, and the history meeting and webinar list. It also takes in detail, participant, poll and Q&A reports for both meetings and webinars, with survey and activities reports for meetings. One classic OAuth scope, for viewing, is associated with APIs for all of these; the Zoom plugin's `classic-scopes.md` in Anthropic's knowledge-work-plugins repository names it `report:master`.